When a Zoom Virtual Agent web integration needs routing handled centrally by admins and less churn in the app's code, the mode that supports both is campaign mode. This is the view given in the virtual-agent web reference map of the Zoom plugin for Claude, a partner-built plugin in the anthropics/knowledge-work-plugins GitHub repository. The same map also names a mode that "can increase friction and should be selective", and that warning applies to Entry ID mode.